**`AttachmentListResponse` in Anthropic's Compliance API**

`AttachmentListResponse` is a response type that belongs to the List project attachments endpoint of Anthropic's Compliance API, `GET /v1/compliance/apps/projects/{project_id}/attachments`, which lists a project's attached files and documents. The type is defined as one of two alternatives, so a value is either a `ProjectFile` or a `ProjectDoc`. The API reference writes the definition this way:

```
AttachmentListResponse = ProjectFile or ProjectDoc
```